**Worked example: Optiver re-tests effort levels on its intern exam**

Effort settings determine how much a model reasons, checks, and explores before it answers. More effort often means more tokens, so the default setting a team picks is how it balances quality against cost. Anthropic's article "How to evaluate new models" therefore advises re-testing every effort level when a new model lands. Global trading firm Optiver supplies a concrete case.

**The test.** One of Optiver's several evals is the exam it gives its trading interns. It has 88 questions on market mechanics, derivatives pricing, and risk and hedging.

**The procedure.** Each model sat the full exam five times at each effort level, from low to extra-high. No tools were provided.

**The comparison.** Optiver set the newer Opus model against its predecessor:

| Model | Effort | Score |
|---|---|---|
| Claude Opus 5.5 | Medium | 75.7% |
| Claude Opus 5 | Extra-high | 75.0% |

**The token count.** In reaching its score, Claude Opus 5.5 at medium effort used 53% fewer output tokens than Claude Opus 5 at extra-high.

**Reading the result.** The two scores are 0.7 percentage points apart, and Anthropic describes the outcome as a match: the new model equaled the old model's extra-high score at a lower setting, for about half the reasoning budget.

Optiver was one of three companies in the article to see this pattern. Deloitte and Factory also each found that a new model at lower effort matched or beat an earlier model at higher effort.